While decommissioning an old data center, a developer on a legal drafting tool pruned the addresses permitted to use Claude and got a 400. Her script guesses the reason by searching the message text.

Claude Platform's IP allowlist Admin API, in beta under header `admin-ip-allowlist-2026-10-22`, gives her something firmer to branch on. The code sits in `error.details.error_code`, and related fields sit next to it inside `error.details`.

Two 400 codes apply to pruning while the allowlist is on. `ip_allowlist_would_lock_out` says the proposed list omits the address that sent the request. That address comes back in `current_ip`, and the fix is to include a range covering it. `ip_allowlist_cannot_remove_last_range` says the proposed list has no entries at all. She either keeps one range or has someone who manages the allowlist switch it off in settings first.